**Create the workspace first when the key policy names workspaces**

An AWS KMS key policy can only name workspaces that already exist. So if your policy enumerates workspaces, a brand-new one is absent from it while it is being created, and picking the key then causes an attach failure. Leave the key unselected, finish making the workspace, and update the policy to include it afterward. This ordering rule concerns customer-managed encryption keys (CMEK) on Claude Platform on AWS.